A platform engineer, Priya, wants her test project to use the code in the Anthropic SDK for Python's GitHub repository itself, instead of the package she would get from `pip install anthropic`. She would like to do it with a single command.

CONTRIBUTING.md in anthropics/anthropic-sdk-python covers using the repository from source, and installing via git is one of the options it lists. The command is:

```sh
$ pip install git+ssh://git@github.com/anthropics/anthropic-sdk-python.git
```

Here `pip` is pointed at the repository through a `git+ssh://` URL instead of a package name. The same document also describes building from source and installing the resulting wheel file as an alternative, but the git install is the one-line route Priya was after.